`message.from.id`, the sender's identity, is the kind of value a Claude Code channel should check against its allowlist. `message.chat.id`, the identity of the chat or room, is the wrong one. The two differ in group chats, and a channel that gated on the room would let anyone in an allowlisted group inject messages into the Claude Code session. In TypeScript the check reads:

```ts
if (!allowed.has(message.from.id)) {  // sender, not room
  return  // drop silently
}
```

Channels are MCP servers in research preview, and Team and Enterprise organizations must explicitly enable them.